A developer at a board-game publisher is wiring up a wall display with two panels. The left panel should show how many tokens Claude consumed and what they cost. The right should show how designers are using Claude in claude.ai. Because both sound like "usage," the first draft points them at one data feed.

Claude offers administrators two separate families of reporting APIs, and each panel needs a different one. The Usage and Cost Analytics API reports token usage and cost, for a Claude Console organization or a Claude Enterprise organization, so it feeds the left panel. The Analytics APIs report either Claude Code use or how people use Claude in Claude Enterprise, so they feed the right panel from the publisher's Claude Enterprise organization.

Before calling either family, the display's backend needs an Admin API key or token.